# `claude_code.plugin_installed` and `claude_code.plugin_loaded`

`claude_code.plugin_installed` and `claude_code.plugin_loaded` are OpenTelemetry events that Claude Code exports to an organization's backend once an exporter is configured. The first tells an administrator which plugins get installed and where they came from. The second fires at session start, once for each enabled plugin, which reveals which plugins are active and in how many sessions. Names of plugins that are neither built in nor from official-tier marketplaces are redacted or omitted by default.